**`requestState` as the carrier of earlier answers**

`requestState` holds the answers that a Model Context Protocol server collected in earlier elicitation rounds. In the multi-round Azure DevOps example of SEP-2322 (Multi Round-Trip Requests, created 2026-02-03, Final status), the server encodes the resolution it already received into this string, so that it is available whichever server instance handles the next retry. The client treats the value as opaque and echoes it. Its `inputResponses` on that retry contains only the new elicitation answer, `duplicate_of`.

```json
"inputResponses": {
  "duplicate_of": {
    "action": "accept",
    "content": { "duplicateOfId": 4301 }
  }
},
"requestState": "eyJyZXNvbHV0aW9uIjoiRHVwbGljYXRlIn0..."
```